A demand generation manager wants a target list that updates itself when companies grow into or out of her criteria. A colleague wants a fixed group of 230 hand-picked accounts. The Common Room plugin's prospect skill has Claude ask whether to use an existing segment or create one, and it offers two ways to create one.

If the criteria map to Common Room filters, Claude offers a segment built from those filters with `commonroom_create_segment`. It stays current as companies start or stop matching, which suits the manager. Otherwise Claude creates a segment with no filter and adds the saved records with `commonroom_update_object`, up to 100 per call. The colleague's 230 accounts would take at least three calls.